**Restoring blocked Claude Tag routines and channel actions**

To stop Claude Tag's permission checker from refusing actions that ran before Claude Sonnet 5 was disabled on an Enterprise plan, an Owner or Admin re-enables that model. Claude Opus 5 needs enabling as well where members rely on personal connectors in Slack channels. There's no need to delete existing auto mode allow rules, and each session and routine stays on its selected model. A blocked routine shows the fix at its next run by completing its API calls. Both models are switched on at `claude.ai/admin-settings/models`, the **Models** page, under **Model access**.